Employees at a logistics firm are being asked to approve Google Cloud settings before they take effect, and the help desk wants to know why. The firm delivers those settings from a bootstrap server, which hands configuration values to the app.

In Claude Desktop on 3P with Google Cloud's Agent Platform (formerly Vertex AI), several keys are marked "consent required", including `inferenceVertexBaseUrl`, `inferenceVertexOAuthClientId`, `inferenceVertexWorkforceAudience`, `inferenceVertexWorkforceUserProject` and `inferenceVertexWorkforceOidc`. When a bootstrap server delivers one of these values, it applies only after the user approves it. The exception is when machine-scoped device management set that server's address. The `trustBootstrapDelivery` key overrides this default.

Administrators who want no approval step can also set the values in an MDM profile, the local configuration file or the Enterprise Admin Console, where approval is never needed.